A `400 Bad Request` does not prove that a Model Context Protocol (MCP) server is legacy. Under Streamable HTTP revision 2026-07-28, modern servers answer with the same status for header-validation failures, `UnsupportedProtocolVersionError` and `MissingRequiredClientCapabilityError`. A client that speaks both modern (per-request-metadata) versions and a legacy version built on the `initialize` handshake therefore SHOULD read the body of a `400` before it falls back. Sending a modern request first is optional (MAY), and it is how such a client detects the server's era.